**Q: Does `/debug` in Anthropic's Engineering plugin do anything with tickets?**

It does when a project tracker is connected. The skill marks that tool with the placeholder `~~project tracker` and gives Claude two instructions for it. One is to search for related bug reports or known issues. The other is to create a ticket for the fix once the fix has been identified. Both depend on the tracker being connected. The project tracker is one of three connectors that this knowledge-work-plugins skill names, alongside monitoring (`~~monitoring`) and source control (`~~source control`), each with its own instructions.